**Anatomy of a Voyage AI embeddings request over HTTP**

The Atlas Embedding and Reranking API serves Voyage AI models over HTTP. An embedding is a list of numbers that represents a text so that semantic similarity can be measured. The following `curl` command asks `voyage-4` for two of them:

```bash
curl https://ai.mongodb.com/v1/embeddings \
  -H "Content-Type: application/json" \
  -H "Authorization: Bearer $VOYAGE_API_KEY" \
  -d '{
    "input": ["Sample text 1", "Sample text 2"],
    "model": "voyage-4",
    "input_type": "document"
  }'
```

Two headers accompany the request. One declares the body as JSON, and the other presents a model API key from MongoDB Atlas as a bearer token. The body names the texts in `input`, the model in `model`, and the kind of text in `input_type`.

The API answers with JSON:

```json
{
  "object": "list",
  "data": [
    {
      "object": "embedding",
      "embedding": [-0.013131560757756233, 0.019828535616397858 /* ... */],
      "index": 0
    },
    {
      "object": "embedding",
      "embedding": [-0.0069352793507277966, 0.020878976210951805 /* ... */],
      "index": 1
    }
  ],
  "model": "voyage-4",
  "usage": {
    "total_tokens": 10
  }
}
```

At the top level, `object` is `"list"`, `model` names the model, and `usage.total_tokens` reports token usage, which is 10 here. The `data` array carries the results. Every entry is marked `"object": "embedding"` and pairs an `embedding` array of floats with an `index`.

The host `ai.mongodb.com` accepts Atlas model API keys, with one exception. A key scoped to a geography is used with the endpoint for that geography.